**Q: Writing a config allowlist for our Microsoft Foundry (hosted on Anthropic) service. Which Claude models should be flagged as able to call tools from code?**

For programmatic tool calling, where Claude's code invokes your tools inside a code execution container, flag these 18 models, all through the Messages API:

- Claude Fable 5.2, Fable 5.1, Fable 5
- Claude Mythos 5.2, Mythos 5.1, Mythos 5
- Claude Opus 5.6, Opus 5.5, Opus 5, Opus 4.8, Opus 4.7, Opus 4.6, Opus 4.5
- Claude Sonnet 5.6, Sonnet 5.5, Sonnet 5, Sonnet 4.6
- Claude Haiku 5.5

The same list holds for Claude Models on Google Cloud (Anthropic managed), so one allowlist covers both. Leave out Claude Mythos Preview, which isn't listed on either platform. Requests need code execution tool version `code_execution_20260120` or later.